A new Claude model has just shipped, and the developer of a hiking-route description service wants to estimate what prompt caching would save on it. The quickest route seems to be reusing a measured figure quoted in the claude-api skill's cost guide.

That shortcut skips a required step. Per-model figures live on Anthropic's Pricing and Cost Optimization pages and change with each model release, so both pages must be fetched before any saving is sized. The price of a cache read, for instance, differs by model, and no single figure holds for all of them.

If a fetched page disagrees with a measured figure in the skill's guide, the page wins. The developer pulls the current numbers for the exact model in use, builds the estimate from them, and treats it as directional until it has been validated on the service's own traffic.